Deep in a cleanup branch, backend developer Kwame finds a response field that looks unused. He is tempted to delete it, but he joined the company a month ago and has no idea which other teams read that field, or who is responsible for the service two hops away.

This is a moment for api-discovery, part of the Postman plugin for Claude. It is meant to be used before changing or removing an HTTP endpoint or field, so Kwame should turn to it before the deletion. It also serves his broader questions, since it is for finding an API, its owner or its consumers. The same component applies when integrating a public provider and when locating Postman resources that already exist.